**Q: I got a project sharing event with `audience: []`. That means no restrictions, so everybody can see it, right?**

It means the opposite. On a `claude_project_sharing_updated` activity, an empty `audience` array says that the Claude project is visible only to the user who created it.

The Claude Compliance API records this activity in `GET /v1/compliance/activities` when a project's sharing settings are updated. Wider visibility is spelled out by entries in the array, each an object with a `type`. The value `"public"` marks a public audience, and `"organization"` means that members of the owning organization can see the project. For example, this value shares the project with the organization:

```json
"audience": [{"type": "organization"}]
```

The affected project is identified by `claude_project_id`.